`example_search_users`, a tool in the mcp-builder skill's example server for MCP (Model Context Protocol) TypeScript SDK v2, declares four arguments in a `z.strictObject` schema, each with a `.describe()` text. `ResponseFormat` is a TypeScript enum of "markdown" and "json". The skill is in Anthropic's anthropics/skills repository.

```typescript
inputSchema: z.strictObject({
  query: z.string().min(2).max(200).describe("Text to match against user names and emails"),
  limit: z.number().int().min(1).max(100).default(20).describe("Maximum number of users to return"),
  offset: z.number().int().min(0).default(0).describe("Number of matches to skip, for pagination"),
  response_format: z.enum(ResponseFormat).default(ResponseFormat.MARKDOWN)
    .describe("'markdown' for readable text, 'json' for structured data")
}),
```